A flooring installer went into payroll week worried about the bank balance. The run is now staged, the flags are resolved and the books entry is posted, and he asks what to look at next. The payroll-prep skill in Anthropic's small-business plugin names three nearby steps that Claude can offer. When cash was the worry going in, the natural one is "can I make payroll": `/plan-payroll` runs the forecast and the invoice chase in front of the next run. "Cash forecast", the `cash-flow-snapshot` skill, shows what this run does to the next 30 days. "Taxes", through `/tax-prep`, fits when quarterly estimates or 1099s are coming due. Claude is told to offer at most three and to skip any offer the owner already declined in the session, so an installer who turned down tax help earlier does not hear it again.